**Pre-launch checklist for Claude prompts of 20k+ tokens**

Long context prompting means giving Claude large documents or data-rich inputs, 20k+ tokens in size. Before shipping such a prompt to a current Claude model (Claude 4.6 and later models or Claude Haiku 4.5), go through these four questions.

1. **Is the long material at the top?** Long documents and inputs belong near the start of the prompt, above the query, the instructions and the examples. This order improves performance across all models.

2. **Does the query come last?** In tests, a query at the end improved response quality by up to 30 percent, especially with complex inputs made of several documents. The figure is an upper bound from tests, so a given prompt may gain less.

3. **Do the XML tags follow the shape of the content?** Content with a natural hierarchy should be nested: an outer `<documents>` tag, with each item in its own `<document index="n">` tag. Tag names should describe what they hold and remain the same across all of the application's prompts.

4. **Does Claude quote before it works?** Asking Claude to quote the relevant parts of the documents first helps it concentrate on what matters and ignore the remainder. One pattern gives the quotes and the answer separate tags.

For a set of meeting transcripts, a closing instruction that satisfies items 2 and 4 looks like this:

```text
Find quotes from the transcripts that are relevant to the launch date. Place these in <quotes> tags. Then, based on these quotes, list every decision about the date. Place the list in <info> tags.
```